**Q: Old sessions pile up on our users' machines in our third-party Claude Desktop deployment. Can admins clear them out automatically, and pause that for certain people?**

Both became possible in Claude Desktop v1.52386.0 (2026-09-10), which added organization-set session retention for third-party (3P) deployments. Each surface has its own setting: `chatSessionRetentionDays`, `coworkSessionRetentionDays`, and `codeSessionRetentionDays`. Each takes 1 to 3650 days and deletes that surface's idle sessions from the device, along with their files, after that many days without activity. A setting left unset deletes nothing.

To pause deletion, set `sessionRetentionHold`, a legal hold that suspends all automatic deletion for the users it is set for. Retention leaves Projects, Spaces, and memory in place, and a Code session's uncommitted work stays on disk.